Six months ago a nonprofit's analyst had Claude build a guide to their donor database. Now questions about email campaigns come back with wrong numbers, because campaign data was never covered.

Iteration Mode of the data-context-extractor skill, in Anthropic's Data Analyst plugin, extends an existing skill. Step 1 is loading it: Claude asks her to upload the skill as a zip or folder, or locates it if it is already in the session, and reads its SKILL.md and reference files to learn what is already documented. Step 2 identifies the gap with the question: "What domain or topic needs more context? What queries are failing or producing wrong results?" Common gaps are a new data domain (marketing, finance, product and so on), missing metric definitions, undocumented table relationships and new terminology. Her campaign problem is a new marketing domain.